`aws-external-anthropic:UpdateWorkspace` and `aws-external-anthropic:CreateWorkspace` are the IAM actions involved in attaching a customer-managed encryption key (CMEK) to a workspace on Claude Platform on AWS. The principal you sign in with needs one or the other. It also needs three AWS KMS permissions on the key itself: `kms:DescribeKey`, `kms:Encrypt`, and `kms:Decrypt`. Separately, `kms:ListKeys` together with `kms:DescribeKey` lets you pick the key from a list, which is optional.